For a museum-catalog app written in Rust, the developer wants one general rule for the Claude agent's tools plus an exception: web search should be off. She is looking for where the general rule goes and where the exception goes.

Both are set on the agent toolset of Managed Agents (beta), a bundle of tools configured as one value. In the Anthropic Rust SDK it is built with `BetaManagedAgentsAgentToolset20260401Params::new()`. Toolset defaults go through `.default_config(...)`, and per-tool settings go through `.add_config(...)`. The types below come from `anthropic::types::beta::agents`.

```rust
let toolset = BetaManagedAgentsAgentToolset20260401Params::new()
    .default_config(
        BetaManagedAgentsAgentToolsetDefaultConfigParams::new()
            .permission_policy(BetaManagedAgentsPermissionPolicy::auto()),
    )
    .add_config(BetaManagedAgentsWebSearchToolConfigParams::new().enabled(false));
let params = AgentCreateParams::builder()
    .name("Catalog Helper")
    .model("claude-opus-5-6")
    .build()
    .add_tool(toolset);
```

The last line attaches it: `.add_tool(toolset)` on `AgentCreateParams` gives the whole configured toolset to the agent.